**A new plugin version was waiting on its content scan when I switched the served version with the Claude Enterprise Plugins API. Will it go live by itself once the scan finishes?**

It won't. A successful `POST /v1/organizations/plugins/{plugin_id}` cancels any wait. The version that was waiting for its content scan remains stored, but members are served it only if someone chooses it.

The same request sets the plugin's pin through the API, which changes how edits in claude.ai behave. From that point, saves in claude.ai no longer change the served version. That lasts until someone chooses a version in claude.ai or a publish into the plugin goes through. Neither of those events unpins the plugin, which stays pinned in both cases.